**Putting Amazon Bedrock or Google Cloud models in Claude Code's model list**

Organizations that want Amazon Bedrock or Google Cloud model IDs to show up under Claude Code's `/model` command can place them in a curated list. That list does not have to sit alongside the default choices. An organization can keep the built-in lineup and add its own entries, or swap the built-in lineup out for its own set. Either arrangement is made through the `modelPicker` setting.